Following a rulemaking at the level of its docket, or retrieving the public comments filed on it, calls for a feed that holds dockets, comments and supporting documents. The reg-feed-watcher skill's catalog in Anthropic's regulatory-legal plugin names one for that job. It returns JSON and is not fully open: a free API key has to be registered at open.gsa.gov/api/regulationsgov/. The recommended service is the Regulations.gov API, whose address as of May 2026 was `https://api.regulations.gov/v4/documents`.